AIG, the global insurance organization, recognized in 2023 that manual effort was slowing its underwriting process. Data arrived from insurance brokers, clients and third parties across many formats, and taking it in and reviewing it was done by hand. The company did not have the resources to review every applicable submission and believed that this represented missed opportunities for growth. According to Anthropic's case study "Reinventing commercial underwriting," AIG responded by setting out to embed AI at the core of its underwriting business.